**Indexed and named placeholders without a matching argument (Claude Code skills)**

Indexed placeholders and named placeholders in a Claude Code skill behave differently when their argument is missing. An indexed placeholder, such as `$2` in a skill invoked with only one argument, stays in the content unchanged. A named placeholder, one declared in the `arguments` frontmatter list, expands to an empty string. With `arguments: [issue, branch]` and a single argument, `$issue` receives the value and `$branch` becomes empty.